Svetlana created a set of instructions named `deploy` on claude.ai for publishing her band's website. In her Claude Code terminal, `/deploy` does something else: it follows an old `.claude/commands/deploy.md` file that a friend left in the repository.

A synced skill, one that Claude Code downloads from a claude.ai account, yields when its name matches another command. Typing the shared `/<name>` in the terminal runs commands such as these instead of the synced skill: a built-in command, a bundled skill that ships with Claude Code, a skill at any local level, or a file in `.claude/commands/`. Her friend's file therefore takes `/deploy`. To run her own skill, Svetlana opens `/skills`, finds its full name on the row labeled `claude.ai sync`, and types `/` followed by that name.